**Sending a prompt stored on an MCP server to Claude**

My Model Context Protocol (MCP) server defines a prompt called `my-prompt`. How do I use it as the conversation in a Claude request from TypeScript?

**Answer:** Fetch the prompt through your connected MCP client, then convert its messages with `mcpMessages`, a beta helper in the Anthropic TypeScript SDK that maps MCP types to Claude API types. The converted value goes in the `messages` field of `anthropic.beta.messages.create()`:

```typescript
import { mcpMessages } from "@anthropic-ai/sdk/helpers/beta/mcp";

const anthropic = new Anthropic();

// mcpClient is an already connected MCP Client
const { messages } = await mcpClient.getPrompt({ name: "my-prompt" });
const response = await anthropic.beta.messages.create({
  model: "claude-opus-5-6",
  max_tokens: 1024,
  messages: mcpMessages(messages)
});
console.log(response.content);
```

If the prompt contains a value the Claude API doesn't support, `mcpMessages()` throws `UnsupportedMCPValueError`.